**Red Team Access: Multi-Factor Authentication**

Red Team Access in Anthropic's Cyber Verification Program (CVP) requires phishing-resistant multi-factor authentication (a FIDO2/WebAuthn security key, passkey, or smartcard/PIV) from the time of access. It must protect:

- accounts that can sign in to the Granted Workspace (the workspace with the grant) or hold credentials for it;
- Approved Users' accounts at the customer's identity provider;
- AWS, Google Cloud, or Azure identities that can call the model;
- administrative access to anything that issues or stores model credentials;
- any virtual desktop or enclave used to meet the requirements.

Email magic-link sign-in must be disabled.